Identity profiles in @Claude's configuration are resolved separately from the other fields, as an additive union. The `config-guide` skill of Anthropic's claude-tag-troubleshoot plugin states that every profile bound to any scope in the chain applies. That chain consists of the channel agent scope and the workspace agent scope (overlays bound to a Slack channel or workspace, where they exist) and the org-level agent.